The code in a used-car marketplace's repository says Claude should follow one set of instructions in the dealer-support Slack channels, yet the live behavior keeps differing. Sales staff rewrite the instructions by hand, and the developer's script, which calls the Claude Tag API, only restores them on its next run.

Claude Tag read-only mode addresses this. It is an organization setting that makes claude.ai and Slack refuse most manual changes to Claude Tag, so values set by scripts or Terraform configuration hold. An organization owner turns on **API / Terraform read-only mode** in claude.ai, on the **Advanced** tab of Claude Tag's **Slack** page.

The mode doesn't refuse every change. People can still edit what a Claude Tag Bundle holds (Bundles give Claude access to things such as repositories). The Claude Tag API is in beta and available to Claude Enterprise organizations only.